Leaving `methods` out of this request body for the Claude Tag API (beta, Claude Enterprise only) permits just `GET`, `HEAD` and `OPTIONS`:

```json
{"match": {"hosts": ["example.com"]}, "action": {"type": "allow"}}
```

Afterward, in an Anthropic-hosted environment, a `POST` to `example.com` that relied solely on the environment's network access setting is refused, unless another allow rule or a Bundle credential covers it. The cause is that an allow entry limiting a host to some methods or paths, at any precedence level, makes Agent Proxy refuse unmatched requests to that host. Neither a `*` entry nor a port-only limit triggers this.